Where do an agent's skills show up when you read it from Terraform? Tomás, a consultant who inherited a client's Claude Managed Agents setup, asks this while drawing up an inventory of what each agent has attached.

In the Anthropic Terraform provider (public beta, installed with `source = "anthropics/anthropic"`), the `anthropic_beta_agents` data source returns agents in its `items` list, and each agent has a `skills` list. Every entry of `items.skills` has two nested attributes, named `anthropic` and `custom`. Both are read-only, so Tomás uses them to inspect agents and cannot set values through them.

```hcl
data "anthropic_beta_agents" "inventory" {
  include_archived = true
}

output "skills" {
  value = data.anthropic_beta_agents.inventory.items[*].skills
}
```

His inventory has to look at both `items.skills.anthropic` and `items.skills.custom`. He sets `include_archived` to true because archived agents are left out by default.